# Comparison: Code Ownership at Spotify Before and After Automated PRs

Spotify splits its code base into many thousands of components. A particular team owns each one and is fully responsible for it. Niklas Gustavsson, Spotify's Chief Architect and VP of Engineering, told Boris Cherny in an Office Hours conversation how fleet management, Spotify's infrastructure for changing code across all its repositories, altered what teams could expect.

| | Before fleet management | After Spotify began automating pull requests (PRs) |
|---|---|---|
| Who makes a migration change | Hundreds of teams, manually, over thousands of components | Automation |
| Owning team's role in a merge | In the loop for every merged change | Might no longer be in the loop |
| How changes land | The team could check every PR if needed | Most automated changes are auto-merged without the team seeing the PR |
| Test automation | "A bit sloppy" in some cases | Had to be built out to be much better |

The earlier arrangement was slow. Migrations took many months each, Spotify managed maybe ten per year, and it barely kept up with supported framework versions. Migrations also topped the list of annoyances in internal surveys.

The later arrangement required software that could survive automated changes. Gustavsson said that investment now helps with agents, which use the verification already in place. Spotify is still improving its test automation, which he counts among the most important factors in making agents effective and in feeling comfortable letting them work on source code.

Cherny, who created Claude Code, made the general point. In closed-loop development, an agent receives a task, may fan out and break it down, and does much work with no human in the loop. He called verification the single most important thing there and said companies commonly under-invest in it.